**Plugin code that runs with the installer's permissions**

Some Claude Code plugins execute code within Claude Code, and no sandbox surrounds that code: it holds the same permissions as the person who installed the plugin. Claude Code calls such a plugin a mod. Nobody has to switch the feature on in v2.1.286 or any later release, because those versions have mods turned on by default.